A security engineer opens her queue to find hundreds of warnings about the company's code. Many are false alarms, and developers keep asking her how to fix the real ones.

Semgrep Assistant targets both problems. It is listed under Coding tools and Cybersecurity in Anthropic's "Powered by Claude" directory, a curated list of businesses that use Claude. Semgrep Assistant provides recommendations to review, triage and remediate security findings. Semgrep's listing says its Autotriage feature reduces backlogs by up to 60% by eliminating false positives, and that it suggests which findings can be deferred or ignored. The 60% is an upper figure and Semgrep's own claim.

For the developers' questions, Assistant's remediation guidance gives them code suggestions to fix issues inside their own workflow.